**Get Slack Channel and Get Slack Workspace: where their IDs come from**

Get Slack Channel and Get Slack Workspace each read one object from the Claude Tag API, a beta for Claude Enterprise organizations. They take the API's own IDs: `slch_` for a channel and `slws_` for a workspace. A caller who holds only Slack's IDs runs a lookup first, filtering List Slack Channels or List Slack Workspaces by those Slack IDs. The item that comes back supplies the API ID, which the caller then passes to the matching Get request.